**Contributing a test for someone else's MCP proposal**

An SDK maintainer, or any other contributor, can supply the test for a Model Context Protocol (MCP) Specification Enhancement Proposal (SEP) that someone else authored, since the task is not reserved for the author. Once the pull request is open, its technical correctness is reviewed by the people who maintain the MCP conformance repository. Confirming that the test exists, and that no normative statement is missing from the `sep-NNNN.yaml` traceability file, falls to the SEP's sponsor. The test in question is the SEP's conformance scenario.